An app-scaffolding agent opens many files and occasionally searches the web. Its developer has a precise wish list: begin cleanup past 30,000 input tokens, retain the three latest tool uses, free at least 5,000 tokens each time, and leave search results alone.

Each wish maps to an option of tool result clearing, the `clear_tool_uses_20250919` strategy of context editing on the Claude API (beta). `trigger` is the threshold that starts clearing when exceeded. `keep` says how many tool uses remain afterward. `clear_at_least` is an optional minimum number of tokens to clear, and `exclude_tools` names tools to spare. All four sit in one edit inside `context_management["edits"]`, shown with the Python SDK:

```python
response = client.beta.messages.create(
    model="claude-opus-5-6",
    max_tokens=4096,
    messages=messages,
    tools=tools,
    betas=["context-management-2025-06-27"],
    context_management={
        "edits": [
            {
                "type": "clear_tool_uses_20250919",
                "trigger": {"type": "input_tokens", "value": 30000},
                "keep": {"type": "tool_uses", "value": 3},
                "clear_at_least": {"type": "input_tokens", "value": 5000},
                "exclude_tools": ["web_search"],
            }
        ]
    },
)
```